**Q: After an employee has uploaded a file to Claude, can my team find out which Microsoft sensitivity label it carried?**

For some files, yes, through Claude's Compliance API. For Word, Excel, PowerPoint, and PDF files, the upload event in the Compliance API's Activity Feed can include the IDs of Microsoft Purview sensitivity labels read from the file. This gives your team a view of labels after the upload has happened. Anthropic cautions that not every label or upload is covered. As of its December 9, 2026 announcement, label IDs in the Compliance API were in beta for Claude Enterprise, with availability varying by organization.